**A teammate's config has `max_tokens` at 128000 but a task budget of only 64000. Another service has it the other way around. Which one is misconfigured?**

Neither is wrong on that basis, because the two settings measure different things. `max_tokens` is a hard cap on the tokens generated in one request. `task_budget`, set in `output_config` through the Messages API beta (header `task-budgets-2026-03-13`, supported models such as Claude Opus 5.6), is an advisory cap across the whole agentic loop, which may span many requests.

Since the values are independent, there is no rule that one must be at or below the other. A 64,000-token budget with `max_tokens` of 128,000 is valid, and so is a budget larger than `max_tokens`.